A consultancy runs three products on Claude: a document search assistant, a contract review tool, and a coding agent. After moving from Claude Opus 5.5 to Claude Opus 5.6, search costs rise, one contract review feels thin, and the agent edits files before announcing its approach.

Each symptom matches a difference in working style that a prompt can adjust. With search or document tools, Claude Opus 5.6 might read more than Claude Opus 5.5, sometimes more than needed, so the prompt can ask it to keep research focused. It writes more concisely, and in rare cases too tersely for detailed work such as legal review, where asking for full detail helps. In agentic coding it might call tools before stating its plan; asking for progress updates addresses that.

These prompt changes belong in new conversations, because editing earlier turns returns a 400 error by default on Claude Opus 5.6.